**What the Zoho Projects MCP connector works with**

The Zoho Projects MCP connector, according to its listing in the Claude marketplace, "enables AI assistants to interact with projects, tasks, milestones, and timesheets using natural language." MCP stands for Model Context Protocol. The listing names four kinds of records in that sentence, and it names natural language as the way the interaction with them takes place.